An alerting script at a market-research firm is supposed to notify an analyst whenever an agent runs out of its allowed spend. Occasionally a job stalls at the limit with no alert. The logs show that the thread reported `end_turn`, and the script, which reads thread events only, treated that as a normal finish.

The fix lies in which event the script trusts. In Claude Managed Agents (beta, header `managed-agents-2026-04-01`), a thread's final request can cross the session budget and complete the thread's turn at once. That thread then reports `end_turn` on its own `session.thread_status_idle` event, while the session still reports `budget_reached`.

The dependable signal is the session-level `stop_reason`. The developer should trigger the alert on a `session.status_idle` event whose `stop_reason` is `budget_reached`, regardless of what individual threads reported.